**Questions and answers: persuasive copy in the content-creation skill**

*What headline patterns does the content-creation skill of Anthropic's marketing plugin offer?*
It has seven. Two promise a result: "How to [achieve result] [without common obstacle]" and "[Number] [adjective] ways to [achieve result]". Two set one idea against another: "Why [common belief] is wrong (and what to do instead)" and "[Do this], not [that]". The remaining three are "The [adjective] guide to [topic]", "What [impressive result] taught us about [topic]" and "[topic]: what [audience] needs to know in [year]".

*How does the skill suggest opening a piece?*
With a hook, meaning an opening line built on one of six formulas: a surprising statistic, a contrarian statement, a question, a scenario, a bold claim or a story opening. Each comes with a sample. The question sample is "When was the last time a marketing email actually changed what you bought?" and the contrarian one is "The best marketing campaigns start with saying no to most channels."

*Does it endorse urgency in a call to action?*
Only when the urgency is genuine. "Limited spots available" is one of its examples for that case.

*What does it do about a reader's perceived risk?*
It recommends risk-reducing phrases, listing "Free for 14 days", "Cancel anytime" and "No credit card required".

*Can one email ask for several things?*
The skill recommends a single primary call to action per email or page, on the grounds that too many choices reduce conversions.